**Vani plugin: any support for images or sound?**

Yes, judging by its tool list. The Claude marketplace listing for Vani by Zoho includes three file and media tools: createPicture, createAudio and createFile. They appear alongside the plugin's diagramming tools, such as createFlowchart and createKanban, and its tools for managing Spaces, the workspaces in Vani. The listing identifies createPicture, createAudio and createFile by name only, so it does not spell out which file formats they accept or what inputs they take.